A gardening advice service wants its agent to answer from a handful of trusted horticulture sites. So far the developer has only written "stick to these websites" in the prompt, and she would like an actual setting behind that request.

In Claude Managed Agents (beta), each web tool takes an allowlist named `allowed_domains`, spelled `allowedDomains` in Java and PHP and `AllowedDomains` in C# and Go. The recommendation is an allowlist on each tool. On `web_fetch`, she lists only the sites that the agent needs. On `web_search`, she lists the sites that she wants results from.

A firewall around a self-hosted sandbox cannot replace these lists. The web tools run on Anthropic's servers, so their domain lists are the way to limit them.